# Failure Handling in Commands That Call MCP Tools

A Claude Code plugin command that calls an MCP (Model Context Protocol) tool needs a plan for calls that do not succeed. The tool-usage guide in the mcp-integration skill of Anthropic's plugin-dev toolkit covers both a single failed call and a batch that fails in part.

For a single failed call, the command starts by classifying the error. The types that the guide names include auth, rate limit and validation errors. The user then receives a helpful message and suggested remediation steps, while internal error details stay hidden. Two sample messages show the difference in quality. "Error: MCP tool returned 403" is the poor one, since it only relays a code. The good one begins "Could not create task. Please check:" and lists three conditions: that the user is logged into Asana, that the user has access to the workspace 'Engineering', and that the project 'Q1 Goals' exists.

Partial success arises when a batch operation makes multiple MCP calls and only some of them work. Here the command keeps separate records of successes and failures, and its report takes this shape:

```markdown
3. Report summary:
   - "Successfully processed 8 of 10 items"
   - "Failed items: [item1, item2] due to [reason]"
   - Suggest retry or manual intervention
```

These paths are meant to be exercised in testing. Error cases are one of the guide's three kinds of test scenario, and they cover missing authentication, invalid parameters and non-existent resources. The other two kinds are successful calls, verified against test data created in the external service, and edge cases, which are empty results, maximum results, special characters and concurrent access.